An internal-tools developer at a manufacturing firm is asked which colleague made an administrative change to the company's Claude organization last week. He filters the audit feed down to `anthropic_access` events, because those are the ones his dashboard already shows, and the change isn't there.

The filter hides what he needs. Access Transparency on Claude Platform records human access to covered content by Anthropic personnel, and `anthropic_access` is its event for such views. It does not record the organization's own activity. The company's API calls, admin actions and Compliance API reads are covered by standard event types in the Compliance API Activity Feed. Since both kinds of activity are in that same feed, he can remove the filter and search the standard event types for the admin action. The same holds when he wants to trace the team's own Compliance API reads.